The Intralinks DealCentre AI MCP server, according to its Claude marketplace listing, limits each tool call to the documents that the authenticated user already has permission to see in the DealCentre platform. The listing gives a reason: the AI capabilities are embedded natively in DealCentre and are not layered on top as a separate integration.